**Approval does not unlock extra M3 transactions**

Even when a user approves, a Claude for Manufacturing skill is not allowed to call an Infor M3 transaction that is missing from the permitted list. That list is the record-by-record table in the plugin's shared ERP connector file, which names the only M3 calls a skill may make. The restriction is not special to M3. It is the same write guard that covers NetSuite, the plugin's other ERP, and it is set out in `approval-gates.md`.